`CMA_SANDBOX_MAX_IDLE`, read from the new `.env`, determines the pause before a Docker Compose redeploy of an old self-hosted Claude Managed Agents release. The wait is 1 minute longer than that value, 2 minutes by default, and it lets idle sandboxes save their memory store files. The new Compose directory comes next:

```bash
docker compose stop sandbox
docker compose down
```

Then the old Compose directory, where the command waits until the server is ready:

```bash
docker compose up --build -d
```